The Exotool plugin, which lets users build Progressive Web Apps (PWAs) with Claude by describing them, includes a live preview of the app under construction. According to its listing in the Claude plugin marketplace, every save updates that preview. The app it shows is the one whose screens, logic and stored data Claude designs in the user's Exotool account.